**Where can I get a data-flow diagram for the Claude Office add-ins?**

Anthropic's Trust Center publishes them. The architecture diagrams for Claude for M365 show the path that user prompts, document content, and responses take among the Office add-ins, Claude, and your own infrastructure. Open the Trust Center resources at trust.anthropic.com and filter for "Claude for Excel, PowerPoint, Word". You will find two diagrams listed together: a first-party one, for users who sign in with Claude accounts and send requests straight to Claude, and a third-party one, for requests routed through Amazon Bedrock, Google Cloud Vertex AI, Microsoft Foundry, or an LLM gateway. Pick the diagram matching your deployment mode and review it before rollout.